**What string goes in `azure.scope`? I have our gateway's application ID from Entra but I'm unsure of the format for self-hosted Claude Managed Agents.**

Take either the application ID URI or the application ID of the model gateway's app registration in Microsoft Entra ID, and add `/.default` to the end. With an application ID URI, the settings read:

```yaml
inference:
  credentials:
    supplier: azure
    azure: { scope: "api://11111111-2222-3333-4444-555555555555/.default" }
```

Make sure the value names the gateway's own registration and nothing else. The server sends this token to the gateway, so a token for a different resource would let whoever runs the gateway act as the server at that resource.